`agent-builder.yml`, a GitHub Actions workflow in Anthropic's archived riv2025-long-horizon-coding-agent-demo, holds four hardcoded values that the repository's LEARNINGS.md marks "[must fix]", meaning they break the workflow for any new deployment. Two are in the top-level env block: `env.AWS_REGION` is `us-east-1`, and `env.AGENTCORE_AGENT_ID` is a fixed AgentCore runtime ID. The other two are flags on the `invoke_agent.py` call. The `--region` flag is `us-east-1`, and `--agent-arn` carries a full ARN with account number and region, shown with a placeholder for the account:

```
arn:aws:bedrock-agentcore:us-east-1:<ACCOUNT_ID>:runtime/${AGENTCORE_AGENT_ID}
```